Translating a role-playing game's entire dialogue script produces more text than one reply can hold, so a studio's localization engineer splits each script, translates the parts with Claude Opus 4.6 and glues them back together. Nobody needs the results immediately.

The cap she keeps hitting is the 128K-token output limit of the synchronous Messages API. The Message Batches API raises it: Claude Opus 4.6 supports up to 300K output tokens there when the request carries this beta header:

```
output-300k-2026-03-24
```

The feature is in beta and applies to batch requests only, so synchronous calls stay at 128K. The header also works for Claude Opus 5.5, Claude Opus 5, Claude Sonnet 5.5, Claude Sonnet 5, Claude Haiku 5.5, Claude Opus 4.8, Claude Opus 4.7 and Claude Sonnet 4.6. A translation longer than 300K tokens still needs splitting.